# Preflight checklist: local files and state that Claude Code can reject

Claude Code depends on things on your machine: files, flag values and the git checkout. Go through this list before a run that uses them.

- [ ] **The settings file is no larger than 2 MiB.** Anything above that limit triggers `Error: Settings file exceeds the 2MiB limit`.

- [ ] **The `--agents` value has the right form.** Pass a JSON object directly, or pass a file path in combination with `--print` (`-p`). A path without `--print` is refused with `Error: --agents takes a JSON object, or a file path only with --print (-p)`. This form is accepted:

  ```bash
  claude --print --agents team-agents.json "Check the build"
  ```

- [ ] **The agents file exists and its contents are valid.** A missing file gives `Error: --agents file not found`, and bad contents give `Error: Invalid --agents configuration:`.

- [ ] **The schema is a real JSON Schema.** The `--json-schema` flag accepts nothing else, and an invalid value produces `Error: --json-schema is not a valid JSON Schema`.

- [ ] **The checkout meets teleport's requirements.** Teleport, the feature behind the `/teleport` command, can object to the state of the git stash. It reports `Nothing was stashed: this checkout has a MERGE_AUTOSTASH record` for a checkout holding that record, `Nothing was stashed: refs/stash is set, but git lists no stash entries` when the ref and the list disagree, and `the stash list holds something /teleport did not put there` for an entry that came from elsewhere. `Branch '<branch>' was not checked out` is another teleport requirements error, with the branch name in place of `<branch>`.